**Anthropic says our customers apply directly for ZDR. Do we still check eligibility?**

*We run Claude on Amazon Bedrock, and Anthropic told us that our customers apply to them for zero data retention. What's left for us?*

Being told that puts you on a separate process, the one for letting end customers (your own customers) apply for zero data retention (ZDR), in place of the standard one. On Amazon Bedrock, such a customer becomes eligible only once Anthropic approves them, so you don't make the eligibility check yourself. Your job is to send an enrollment link to each end customer and then check whether Anthropic has approved them. This applies only to companies that Anthropic has told to work this way.